# Migration guide: from the MCP connector to a worker-side client

The MCP connector reaches servers from Anthropic's side, so it needs an HTTP endpoint that Anthropic can reach, directly or through an MCP tunnel. For a server visible only inside your network, Claude Managed Agents (beta; Claude API and Claude Platform on AWS) offers another route: the self-hosted sandbox worker becomes the MCP client, and the server's tools are declared as custom tools. This guide uses `EnvironmentWorker`, which exists only in the Python, TypeScript, and Go SDKs.

**Choose the tools.** Declare only those you mean the agent to use, since every declared tool adds untrusted text to the model's context. Custom tools default to `always_allow` rather than the MCP toolset's `always_ask`, so set a `permission_policy` on each.

**Count the entries.** The agent's `tools` array is capped at 256. The built-in toolset takes one slot as a whole, while wrapped tools take one slot apiece. Thirty wrapped tools plus the toolset use 31.

**Validate the declarations.** The API requires a `name` unique within the agent, a non-empty `description`, and an `input_schema` free of rejected keywords (reference keywords such as `$ref` anywhere; `oneOf`, `anyOf`, `allOf` at the top level).

**Bound each call.** The timeout belongs on the MCP client. In Python (`mcp>=1.24`):

```python
async with (
    streamable_http_client(MCP_SERVER_URL) as (read, write, _),
    ClientSession(
        read, write, read_timeout_seconds=timedelta(seconds=60)
    ) as mcp_session,
):
    await mcp_session.initialize()
    listed = await mcp_session.list_tools()
```

With this setting a hung call ends as an error result instead of stalling.

**Expect a fixed list.** The `list_tools()` call above runs once, at startup. A tool that the server gains afterward is not picked up, and the worker cannot add tools to a running session.